**Seeing what fills the context window**

Release 0.2.86 of the Claude Agent SDK for TypeScript made two things easier for callers. Sending a user message stopped requiring a session ID, since the SDK assigns one itself and `session_id` turned optional in `SDKUserMessage`. An application could also ask how the context window is being used, split up by category, through a new control method named `getContextUsage()`.